Just before a campaign review, everyone on Benedikt's marketing team found Claude unresponsive, and a friend at another company texted that it was failing there too. Benedikt needed to know whether the trouble was on Claude's side and how far along a fix was.

The place to look is status.claude.com. It lists confirmed service incidents, which are disruptions where Claude is unavailable or significantly degraded for all or most users. These are actual technical problems with Claude's systems. For any active incident, the page gives real-time updates on scope, impact, and resolution progress.

One distinction matters when reading it. The message about "unexpected capacity constraints" reflects high demand, not an outage, and capacity issues don't appear on the status page. If Benedikt finds an active incident listed, he can follow its resolution progress there.